"Access refused" is what a bakery owner reports after trying to connect her account to a new recipe-costing tool. The developer is puzzled, because his organization is invoiced by Anthropic and he assumed that its apps open to everyone immediately.

The tool uses Linked billing, a beta OAuth feature of Claude Platform in which customers link their organizations to an app. With invoiced billing, where Anthropic invoices you for API usage and you buy no prepaid credits, a new app still starts in testing. Only people on the app's **Test users** list can link. The approval page refuses anyone else, and the app receives `access_denied` if they go back to it. Each tester must also set a monthly spend cap of $50 USD or less, and testing uses real money. He can add the owner as a test user in the Claude Console, or publish the app.